`tunnel_token_rotated` appears in Anthropic's Compliance API activity feed (`GET /v1/compliance/activities`) when the Cloudflare connector secret for an MCP tunnel was rotated. Two string fields are required, `tunnel_id` and `tunnel_token_id`, while `reason` is optional and can be null. The value in `tunnel_token_id` is the id of the newly issued token, not the old one. Rotation invalidates the previous token, and this activity does not record that previous token's id.